Verifying a record of Anthropic personnel access against the transparency log (beta) raises two questions about the Access Transparency event: where it sits in the organization's signed, append-only log, and what an inclusion proof leaves out. Position is counted from zero and reported as an integer, which an `anthropic_access` event without a leaf doesn't carry. The workspace's UUID falls outside the proof because it isn't a leaf field. The fields concerned are `transparency_log_leaf_index` for the position and `workspace_uuid` for the uncovered value.